An infrastructure engineer moves the merchant agent's tool server onto a shared machine, points it at a network-facing address, and finds that it refuses. This is deliberate behavior in the merchant-mcp-server from Anthropic's anthropics/commerce-agents repository. The server refuses any host other than loopback, the machine's own local address such as 127.0.0.1, unless this variable is set:

```bash
MERCHANT_MCP_UNSAFE_ALLOW_NO_AUTH=1
```

Setting it is a statement that an authenticating gateway sits in front of the server, so he should set it only once such a gateway is in place. The check lives in `commerce_common.mcp_server`. For development, the route described instead is an HTTPS tunnel that terminates on loopback and rewrites the `Host` header.